Linkly's connector for Claude has six webhook tools, used for configuring click webhooks on the Linkly link-management and analytics platform. Three have general names: `list_webhooks`, `subscribe_webhook` and `unsubscribe_webhook`. The other three add "link" to the name: `list_link_webhooks`, `subscribe_link_webhook` and `unsubscribe_link_webhook`. Webhook configuration takes place within the user's authenticated Linkly workspace.